A technical writer has accumulated a large collection of skills in Claude Code, covering style checks, release templates, and glossary work. She wants to decide for herself how much room their descriptive information gets, and she cannot find any setting with "skill" in its name in her notes.

The control is the environment variable `SLASH_COMMAND_TOOL_CHAR_BUDGET`. The name is a legacy one kept for backwards compatibility, which makes it easy to overlook. It overrides the character budget for the skill metadata shown to Claude Code's Skill tool. Without an override, the budget scales dynamically at 1% of the context window, with a fallback of 8,000 characters. To pick her own character count, she sets it before launch; 12,000 here is simply her choice:

```bash
export SLASH_COMMAND_TOOL_CHAR_BUDGET="12000"
claude
```

Placing it under `env` in a `settings.json` file makes it apply every time `claude` runs.